A software consultancy builds drive-through ordering assistants for several restaurant chains, each in its own Claude organization. Some use fast mode, and the team wants a ceiling on that traffic in each pilot workspace. The Set Workspace Rate Limits endpoint of the Rate Limits API handles this on a `model_group` (models that share limits) through two extra limiter types: `fast_otpm` for output tokens per minute and `fast_itpmca` for cache-aware input tokens per minute.

These types are accepted only where the list endpoints show them for that organization, so the script reads each organization's limits first and looks up `rate_limit_id` there. In Python, with an Admin API key:

```python
client = anthropic.Anthropic()

entry = client.organization.workspaces.rate_limits.update(
    rate_limit_id,
    workspace_id=workspace_id,
    limits=[{"type": "fast_otpm", "value": 20000}],
)
```

Claude Platform on AWS doesn't offer this endpoint.